To avoid handling an event twice after rejoining a Claude Managed Agents session, Go code remembers which events it has met. It records everything returned by the history listing, ignores live events that are already recorded, and records each fresh live event ahead of processing it. The memory is a set of event `ID` strings, declared as `seenEventIDs := map[string]struct{}{}` and first filled from `history.Current().ID`. The check inside the live loop looks like this:

```go
event := stream.Current()
if _, seen := seenEventIDs[event.ID]; seen {
    continue
}
seenEventIDs[event.ID] = struct{}{}
```